**I'm new to this and about to leave a long job running while I go make dinner. With the CallMeMCP Phone plugin, what makes the agent get in touch, and whose phone does it ring?**

Your request is the trigger, and the phone is yours. The Claude marketplace listing for CallMeMCP Phone describes its callmemcp component as calling or texting the user's own phone through CallMeMCP when they ask for it. It gives three sample requests: "call me", "text me when it's done" and "ring me if you get stuck". Before stepping away, you could use the second to hear about completion or the third to be reached if the agent gets stuck. The component uses the callmemcp MCP tools, and the plugin needs the /call-me app from callmemcp.com.